While planning a device study, a clinical researcher worries about two gaps: a few background values may go unrecorded, and one arm may lose participants faster than the other. The clinical-trial-protocol skill in Anthropic's anthropics/healthcare repository covers both in its missing-data guidance for the statistical plan.

Missing covariates, the variables that a model adjusts for, are handled by complete-case analysis if few are missing, or otherwise by multiple imputation. For dropouts, the plan compares time to discontinuation using Kaplan-Meier estimates and the log-rank test, tabulates the reasons people left, and assesses whether differential dropout between arms suggests informative missingness.

The report then describes the missingness patterns, gives n (%) missing, lists reasons by arm, presents the sensitivity results, and states the impact on the conclusions.